**Roughly how much does prompt caching cut off a multi-turn Claude Opus 5.5 session?**

About 85% in Anthropic's triage measurement on the Claude API. Three Claude Opus 5.5 sessions of a 20-issue triage job ran at the model's default effort, `medium`, with the 5-minute cache and no pauses between turns. They averaged $1.02 USD each with prompt caching. Billing the same recorded token counts with every input token at the input price and output tokens unchanged gives $6.93 USD, a factor of 6.8. Note that the higher figure comes from re-pricing those sessions and was not a separate run with caching disabled. The model used thinking in 79% of the requests.